**Context trouble in Claude Code. How do I investigate?**

*I suspect something is off with the context in my Claude Code session, and I'd prefer to dig into it myself before asking anyone for help. Is there a built-in command for that?*

Type `/context` in your session. Claude Code 1.0.86, released August 22, 2025, added the `/context` command to help users debug context issues on their own. If you reach Claude through Bedrock or Vertex, a later version matters: Claude Code 1.0.126 (September 26, 2025) enabled `/context` for those two platforms. Version 2.0.8 (October 4, 2025) then fixed how `/context` counted thinking blocks.